The Claude Enterprise security center, released in beta on November 5, 2026, displays Claude's security settings for three products on one page: chat, Cowork, and Claude Code. It then compares those settings with Anthropic's configuration best practices. The page is located in Organization settings, and the benchmark it measures against is Anthropic's own set of recommendations.